After a merger, a car dealership group has one sales assistant that reaches Claude through Microsoft Foundry and another that reaches it through Amazon Bedrock's `bedrock-runtime` with the Converse API. Both need Claude to pull a handful of tools out of a 250-tool catalog on demand.

The feature for this is the tool search tool, which lets Claude find and load tool definitions as needed. Through the Messages API, it is supported on the Claude API, Amazon Bedrock, Claude Platform on AWS, Microsoft Foundry, and Claude Models on Google Cloud, both Anthropic managed and Google managed. The Foundry assistant can adopt it where it stands.

The other assistant needs a change first. On `bedrock-runtime`, tool search is available through the InvokeModel API and not through the Converse API, so its calls must move to InvokeModel before tool search can be added.